A customer-managed key can be attached in the Claude Console by an Organization Admin as part of Enterprise Frontier Safeguards (EFS) setup on Claude Platform. The beta doesn't require one. An organization that chooses to attach it makes a permanent change with no way back. The step also disables some features and can permanently turn on Access Transparency, which records Anthropic personnel access to the data that it covers.